**Editing message 12 versus dropping the wait tool**

Consider a Claude Messages API conversation whose earliest async tool result sits in message 12. Rewriting that result as an ordinary final result invalidates cached content from message 12 on. If the repair also removes the wait tool, the invalidation reaches back to the very beginning of the prompt cache. Conversations whose responses include thinking blocks face one more possible consequence of these edits, a failed prefix check.